**Q: Does Claude Desktop upload my laptop's cloud credential files to the server when I open an SSH session?**

No. In an SSH remote session, where the Claude Code engine runs on another machine, Claude Desktop on third-party (3P) copies no AWS, Azure, or Google credential files to the host.

A credential can still reach the host. Unless a launcher on the host starts Claude Code or the credential kind needs a sign-in on the host, Claude Desktop passes the session's inference credential to the remote engine, and the same account or a root user there can get it. If your configuration uses a Google credentials file, prepare that file on the host yourself.